**Q: What is the zoom-apps-sdk skill in the Zoom plugin for, and can I call it myself like a slash command?**

The zoom-apps-sdk skill is a reference skill in the partner-built Zoom plugin, which lives in Anthropic's knowledge-work-plugins GitHub repository. It holds background material for building web apps that run inside Zoom meetings, webinars, the main Zoom client, or Zoom Phone. Its frontmatter sets `user-invocable: false`, and it is meant to be reached after routing to an in-client app workflow. The skill says to prefer the `choose-zoom-approach` skill first, and then route to zoom-apps-sdk for four topics: the Layers API, Collaborate Mode, in-client OAuth, and runtime constraints.